Lucía maintains a long prompt that has Claude assess rental listings for photo quality, description clarity and pricing. She wants to fix the pricing instructions, but any edit means retesting the whole prompt, so she has stopped touching it.

Splitting the review into a parallelization workflow makes this kind of tuning easier. In that pattern, a complex task becomes several specialized sub-tasks that run simultaneously, and a final request to Claude aggregates their results. Because each sub-task has its own prompt, that prompt can be improved and tested independently. Lucía can revise the pricing prompt, try it against sample listings, and leave the photo and description prompts exactly as they are until she chooses to work on them.